A coordinator agent with subagents can be built on the Slack × Claude Managed Agents bridge in anthropics/claude-quickstarts by listing the other agents as file paths. The `ant` CLI's `ant apply` command takes care of resolving each path and pinning its version. The line added to `agents/slack-assistant.md` is `multiagent: {type: coordinator, agents: [./<other>.md]}`, and the quickstart calls this option the multiagent extension.